# Decision Guide: Choosing a QuickDesign Subtitle Style from What the User Says

The quickdesign skill in anthropics/claude-plugins-community gives Claude rules for captioning videos with `quickdesign video subtitle`. Two questions settle most cases.

**Does the request call for subtitling?** It does when the user wants captions burned into UGC (user-generated-content) reels, TikTok or Reels videos, word-by-word karaoke highlighting, multi-language transcription with chosen fonts or colors, or on-screen text that tracks the spoken audio. The subtitles are added in post-production.

**Which preset fits the wording?**

*Nothing is said about style.* Leave `--style` off. The `default` preset then applies: white bold Montserrat, size 65, five words to a line at the bottom, animated, with a yellow highlight and a 2 px black stroke.

*"TikTok-style", "creator selfie" or "single word pop".* Use `--style tiktok`. One word appears at a time near the bottom, in size 100 bold white Montserrat with a purple highlight, which suits creator content and vertical reels.

*"Clean", "professional", "minimal" or "editorial".* Use `--style minimal`. Lines hold eight words of white, normal-weight Inter at size 60, without highlight or animation, as fits editorial and brand ads.

*"Music video", "lyric video" or "karaoke".* Use `--style karaoke`. Three words sit at the center in size 80 bold white Montserrat, highlighted in yellow.

*"Punchy", "attention grab", "hook style" or "viral".* Use `--style reels-pop`. Single yellow words in black-weight Bebas Neue at size 110 take the center position, with a red highlight and a 4 px black stroke.

A user who names a specific font, color or size gets a preset plus override flags.